A customer's own spend caps are what stop that customer's usage in Claude Platform OAuth linked billing (beta). The app owner shouldn't try to do the same with the **Requests**, **Tokens** or **Your spend** figures on the Claude Console's User profiles page by cutting the customer off at a chosen amount. Those figures refresh about once an hour, and the page doesn't show what the customer paid.